**Claude for Government, Seats page: Assigned vs Limit. What's the difference?**

Each seat tier on the Seats page has both values. **Assigned** is how many of your organization's users are on that tier, and it counts only active users. **Limit** is the number of seats your organization has been allocated for that tier. So a tier showing Assigned 38 and Limit 50 has 38 active users on it out of 50 allocated seats. If Assigned looks lower than you expected, keep in mind that users who aren't active are left out of the count. A self-managed tier may have no Limit at all, because it gets one only if a Limit is set for it.